Claude Opus 4.5 (deprecated) and Claude Haiku 4.5 each have a 200k-token context window on Microsoft Foundry. They are the only two exceptions on that platform. Every other Claude model available through Foundry, including Claude Opus 5.6, Claude Sonnet 5.6 and Claude Haiku 5.5, has a 1M-token context window.